Your Amazon S3 bucket sits in your cloud account and holds a workspace's Sealed Safety Data, while Anthropic has its own record of that bucket. Telling the two apart matters when you read or write Admin API requests for customer-owned storage in the Enterprise Frontier Safeguards beta. The API's name for Anthropic's record, as distinct from the real bucket, is External Storage.